Blocking a tool for certain in Claude Desktop on 3P (third-party mode) is the job of the `disabledBuiltinTools` key. Writing the block as an Auto mode rule does not give the same certainty, since rules for Auto mode, the mode where Claude decides which actions need approval, are applied by a model. For that reason the key holding those rules since version 6.28899.2, `autoModeRules`, should not be treated as a boundary.